**What can code execution reach on the network in our chats and Cowork? The allowlist I got back is empty and I can't tell what that means.**

Read it together with the template. In the Compliance API response from `GET /v1/compliance/organizations/{organization_id}/settings`, `code_execution_domain_allowlist` ("Additional allowed domains") holds only the domains admins added. The string setting `code_execution_domain_allowlist_template` ("Domain allowlist") determines what code execution in chats and Cowork can reach:

- `custom`: the admin-added domains.
- `package_managers`: those domains plus package managers.
- `full_egress`: all domains.

While network access is off, the template is null and the list is empty. An empty list therefore doesn't settle the question: with `full_egress` as the template, every domain is reachable regardless of what admins added.